A meeting that is at capacity hands a Zoom Meeting SDK app a livestream URL through `onMeetingFullToWatchLiveStream(const zchar_t* sLiveStreamUrl)`. A change of meeting topic triggers `onMeetingTopicChanged(const zchar_t* sTopic)`, and a change in AI Companion status triggers `onAICompanionActiveChangeNotice(bool bActive)`. Suspension of participants' activities is signalled by `onSuspendParticipantsActivities()`. According to the partner-built Zoom plugin's guide, these four methods are part of IMeetingServiceEvent.